`<query>` and `<documents>` are the two XML tags in the answer-generation prompt of the Claude Cookbook's retrieval augmented generation (RAG) guide, published in July 2024. The first encloses the user's question. The second encloses the retrieved text, which the prompt describes as context for answering the query. In the Python f-string the two parts read as follows:

```python
prompt = f"""
You have been tasked with helping us to answer the following query:
<query>
{query}
</query>
You have access to the following documents which are meant to provide context as you answer the query:
<documents>
{context}
</documents>
...
"""
```